"If I add any second column, do I lose the full month?" A developer at a film post-production studio has a 31-day Claude report with one row per project and wants finer detail.

The answer depends on the column. The Usage and Cost Analytics API, whose project grouping is in beta (header `analytics-usage-cost-2026-08-24`), tightens its grouping limits only when the request has "another dimension". Four things are exempt from that label: `claude_project_id`, project tags, `cost_type` and `token_type`. This grouping keeps the 31-day range with daily or unset buckets:

```
group_by[]=claude_project_id
group_by[]=token_type
```

Every other dimension counts, and `model` is one example. With `model` added, the longest range drops to 3 days at a `time_bucket_width` of `1d` or unset, up to 5 project tags remain allowed, `ending_at` becomes required, and `1h` and `1m` aren't supported. Breaking a limit returns a `400` error.